**One parser for two kinds of environment**

Devraj's company runs some environments in the cloud and hosts others itself. While writing a tool that retires old ones through the Claude API, he began drafting two separate response classes, one per kind, and wondered whether the duplication was needed.

The beta Archive Environment endpoint, `POST /v1/environments/{environment_id}/archive`, returns a `BetaEnvironment` object. `BetaEnvironment` is the unified Environment resource: the same object type represents both cloud and self-hosted environments. Devraj can therefore treat the response as a single resource type, whichever kind he archived.

In the documented example response, the top-level `type` is `"environment"`, while the nested `config` object carries `"type": "cloud"` for a cloud environment:

```json
{
  "id": "env_011CZkZ9X2dpNyB7HsEFoRfW",
  "config": { "type": "cloud" },
  "type": "environment"
}
```

This excerpt omits the other fields. An environment archived this way cannot be used to create new sessions.